`event.type` is the attribute that each streamed event carries in the Anthropic Python SDK. The events come from `client.messages.create(...)` once `stream=True` is added, which makes the call return an iterable of Server-Sent Events (SSE). A plain `for event in stream:` loop reads them on the synchronous client. `AsyncAnthropic` offers the same interface, with `await` on the `create` call and `async for event in stream:` as the loop.

```python
from anthropic import Anthropic

client = Anthropic()

stream = client.messages.create(
    max_tokens=1024,
    messages=[{"role": "user", "content": "Hello, Claude"}],
    model="claude-opus-5-6",
    stream=True,
)
for event in stream:
    print(event.type)
```